# Code review: a plugin's `.mcp.json` entry for Claude Desktop on 3P

The change adds a remote MCP server that needs OAuth, and users should be able to sign in from the Claude tab, outside **Code**. These two lines of the entry drew comments:

```json
"url": "https://mcp.example.com/${TEAM}/mcp",
"oauth": true
```

**On `"oauth": true`.** Delete this line. Claude Code skips any server whose entry says `"oauth": true`. An entry in Claude Code's format needs no `oauth` field at all, even when the server requires sign-in.

**On the `url`.** A sign-in outside **Code** requires no `${…}` placeholder in `url` or `headers`, so write the address out in full. For the same reason, keep `oauth.clientId` and `headersHelper` out of the entry.

**Outside this file.** Before release, confirm the other main requirements:

- `disableDeepLinkRegistration` is unset or `false` on devices, and users' browsers can open `claude://` links.
- The authorization server supports dynamic client registration and accepts the redirect URI `claude://claude.ai/mcp-auth-callback/sdk`.
- If that server restricts client names, it allows `Claude Code (plugin:<plugin-name>:<server-name>)`, filled in with the names from `plugin.json` and `.mcp.json`.

Ask the server's owner about registration limits too, such as an hourly limit per network address. A client is registered at each user's first sign-in on a device, and again at a sign-in after **Disconnect**. If the server can't meet the requirements, replace it with a managed MCP server.

**Testing.** Run `claude plugin validate <plugin-folder>` on the plugin's own folder, then use the server in Claude Desktop. The app's own Claude Code version may skip an entry that the terminal accepts, and a skipped server still shows as a connector that Claude can't use.